**The fields of an MCP form request**

Tomasz built a server that books meeting rooms. When a booking lacks a team name, his tool fails with an error, and he would rather have the user fill in the blank.

Form-mode elicitation in the Model Context Protocol (MCP), specification 2026-07-28, fits this. Elicitation is a server's request for information from the user, made through the client with the method `elicitation/create`. The form variant's parameters, `ElicitRequestFormParams`, have two required fields: `message`, a string telling the user what information is being requested, and `requestedSchema`, which describes the form's fields. A third field, `mode`, is optional, and `"form"` is its only value.

```json
{
  "mode": "form",
  "message": "Please provide your team name",
  "requestedSchema": {
    "type": "object",
    "properties": { "team": { "type": "string" } },
    "required": ["team"]
  }
}
```

These parameters are meant only for non-sensitive information, and a team name qualifies.